The `error` parameter on a Linked billing OAuth callback signals that the approval produced no connection. Linked billing is part of Claude Platform OAuth, which is in beta, and a connection is the link between a customer's Claude organization and one of your user profiles. On success, `auth.claude.com` redirects to your redirect URI with a code. When `error` arrives in place of that code, there is nothing to exchange. A Python handler can stop there:

```python
if "error" in params:
    raise PermissionError(params["error"])
```